**Appending `response.content` under threshold compaction**

`response.content` in the Anthropic Python SDK holds all the blocks of a reply, including any `compaction` block, which is the summary produced by threshold compaction (a beta Claude API feature). Appending the whole list as the assistant turn passes the summary forward automatically, which is how a conversation continues from the summary alone. Each request keeps sending the `compact_20260112` edit.

```python
response = client.beta.messages.create(
    betas=["compact-2026-01-12"],
    model="claude-opus-5-6",
    max_tokens=16000,
    messages=messages,
    context_management={"edits": [{"type": "compact_20260112"}]},
)
messages.append({"role": "assistant", "content": response.content})
```